**Q: Let me check I have this right. The S&P Global Corp Dev tear sheet fetches one more year of financials than it shows, just to calculate growth?**

That's correct. For the financial summary of the Corporate Development (Corp Dev) tear sheet, the S&P Global tear-sheet skill in Anthropic's financial-services repository tells Claude to pull 4 fiscal years and display 3. The earliest year is used only to compute year-over-year (YoY) growth, which gives the first displayed year a prior year to compare against.

Segment revenue has a shorter window. The skill pulls revenue by segment for the last 2 fiscal years, because two years are needed to calculate YoY growth for the revenue mix.